Managing an Anthropic organization from Rust starts with a dependency step and continues with chained method calls. Members are reached through `beta()`, then `organization()`, then `users()`, as in this Claude Admin API listing with a limit of 10:

```rust
client.beta().organization().users().list(UserListParams::new().limit(10))
```

Before code like this can be used, the Rust SDK crate has to be in the project with the right feature enabled. That feature is named `admin`, and the command is `cargo add anthropic --features admin`.